**Q: How can my plugin make Claude Code check that the work is really finished before the agent wraps up?**

A: Add a Stop hook. The plugin-dev hook-development skill says that a Stop hook executes when the main agent considers stopping and is used to validate completeness. Its decision output has three fields:

```json
{
  "decision": "approve|block",
  "reason": "Explanation",
  "systemMessage": "Additional context"
}
```

A `decision` of "approve" lets the agent stop, and "block" with a `reason` has it continue. The skill's example uses the matcher "*" with a prompt-based hook, one that an LLM evaluates, which verifies that tests ran, the build succeeded and questions were answered:

```json
{
  "type": "prompt",
  "prompt": "Verify task completion: tests run, build succeeded, questions answered. Return 'approve' to stop or 'block' with reason to continue."
}
```